A stream from the Claude API opens without trouble, delivers part of a reply to a Rust program, and then the API reports an error. The Claude API Rust SDK does not retry at this stage, since the stream is already running, so the program has to recognize the error itself. The thing to look for is `anthropic::StreamError::Event`, and `kind()` is the method available on it.